An engineering director at a furniture retailer has to argue for a tooling budget. His finance lead wants numbers on payoff, and his programmers want to know how their days change once they oversee an AI's work instead of typing every line themselves.

He can point both groups to "Claude Code Best Practices: Power User Insights from Lightspeed Portfolio Companies," an on-demand Anthropic webinar. It features power users of Claude Code who share three things: advanced techniques, quantified ROI (return on investment) insights, and practical guidance on evolving from traditional coding to AI-powered development supervision. The ROI material addresses the finance lead's question, and the guidance on supervision addresses the programmers' question. Two of the featured speakers are CTOs, Adam Mhatre of Photonium and Matt Moore of Chainguard, and they appear alongside Thariq Shihpar of Anthropic.